**Q: Will the batch queue cap and the web search limit show up when I pull org-wide Claude limits, or only the models?**

Both appear. In Claude Platform's Rate Limits API, part of the Admin API, `/v1/organizations/rate_limits` returns the limits applied at the organization level to the Messages API and its supporting resources. The response holds one entry per rate limit group, which is a set of limits that apply together. Model groups, in which several model versions share limits, are one kind of entry. The other groups cover the Message Batches API and the web search tool.

Coverage ends there. Limits for other products, Claude Managed Agents among them, are not returned by this endpoint, so a report built from it describes only the Messages API side of your organization.